A tools developer at a media company wants her script to print a summary after each change to a trusted identity provider: what it is called, who changed it and whether key fetching looks healthy.

Everything she needs is in the `FederationIssuer` object returned by the Claude API's Update Federation Issuer endpoint, `POST /v1/organizations/federation_issuers/{federation_issuer_id}`, which requires an `org:admin` OAuth access token. The object describes a registered external OIDC provider and has `type` `"federation_issuer"`. It includes `id`, `name`, `issuer_url`, `jwks`, `check_jti`, `max_jwt_lifetime_seconds` and `jwks_polling_disabled_at`. Timestamps arrive as `created_at`, `updated_at` and `archived_at`, with actor IDs in `created_by_actor_id`, `updated_by_actor_id` and `archived_by_actor_id`. Key polling is reported in a `poll_status` object:

```json
"poll_status": {
  "consecutive_failures": 0,
  "last_fetched_at": "2019-12-27T18:11:19.117Z",
  "next_poll_at": "2019-12-27T18:11:19.117Z"
}
```